**Calling the Claude API from a JavaScript or TypeScript backend**

A developer who writes server-side code in JavaScript or TypeScript and wants that code to talk to Claude can use an Anthropic library built for the purpose. A Node.js service that sends a user's question to the Claude API and reads back the answer is a typical case. The library that fits is the Anthropic SDK for TypeScript. Its target is server-side applications, and use inside a web browser is turned off by default.